Every request that reaches a library consortium's catalog tool server gets the same access, whoever started it. The developer left login off because the private connection from Claude already authenticates itself, and now wants the server to decide what each librarian may see or edit.

With MCP tunnels on Claude Platform (research preview), the recommended setup is to require OAuth on every upstream MCP server, meaning each MCP (Model Context Protocol) server behind the tunnel. Configure it as described in the MCP authorization spec at https://modelcontextprotocol.io/specification/2025-11-25/basic/authorization. There are two gains. OAuth provides defense in depth on top of the tunnel's transport authentication, so that authentication is no longer the only check. It also allows user-level authorization at the data layer, which is what the catalog server needs in order to treat librarians differently.